**SDK spellings of project report fields**

`claude_project_id` and related fields change spelling across Anthropic's SDKs when you work with Usage and Cost Analytics API reports by project (beta, Claude Enterprise with access to project tags) and the name lookups that go with them.

| API field | Java | PHP | C#, Go |
| --- | --- | --- | --- |
| `claude_project_id` | `claudeProjectId` | `claudeProjectID` | `ClaudeProjectID` |
| `project_id` | `projectId` | `projectID` | `ProjectID` |
| `project_name` | `projectName` | `projectName` | `ProjectName` |
| `time_bucket_width` | `timeBucketWidth` | `timeBucketWidth` | `TimeBucketWidth` |

In C# and Go, `amount`, `usage` and `cost` also become `Amount`, `Usage` and `Cost`.